A physician-researcher drafting a methods paragraph needs to say where her tool's way of marking negated, past and family findings came from, with citations.

For the clinical-note-extract skill in Anthropic's anthropics/healthcare repository, the assertion-classes reference gives the lineage. The scheme of three independent axes (`presence`, `temporality`, `experiencer`) is the ConText orthogonal-axes model of Harkema, Dowling, Thornblade and Chapman (*J Biomed Inform.* 2009;42(5):839-51). The skill follows that model as operationalized in the ShARe/SHARPn schema (Mowery et al., CLEF 2014; Elhadad et al., SemEval-2015 Task 14). For benchmark compatibility, it adds a deterministic projection to the i2b2 2010 assertion classes of Uzuner, South, Shen and DuVall (*JAMIA.* 2011;18(5):552-6). Her paragraph can thus cite ConText for the model, ShARe/SHARPn for the schema, and i2b2 2010 for the flat benchmark labels.